**I keep seeing strings like `claude_chat_created` around the Compliance API. Are those just labels, or can I use them in a request?**

You can use them. They are activity types, and the Compliance API's Activity Feed, served at `GET /v1/compliance/activities`, accepts them as values of its `activity_types[]` filter. Passing `claude_chat_created`, for example, filters the feed by that activity type.

Calling the feed needs a key with `read:compliance_activities` or the read-only audit scope `read:org_audit`. That can be a Compliance Access Key created with the scope, or a Console Admin API key created while the Compliance API was enabled for the organization.